To put real Slack channels next to Claude configuration changes, a developer at an architecture practice tries to join event rows to data saved from earlier API calls. The join returns zero matches.

Claude Tag's Activity Feed events identify a channel or workspace by an agent ID prefixed `cagt_`, and no Claude Tag API response holds that ID. The bridge to Slack is the `ccr_agent_slack_binding_created` event, which has the agent ID in `agent_id` and Slack's own IDs in `slack_team_id` and `slack_channel_id`. For a workspace, `slack_channel_id` is empty.

She can build a lookup table from these events, keyed by `agent_id`. It may have gaps, since the event exists only if the feed recorded one, and the feed records nothing while the Compliance API is off. The Claude Tag API is a beta for Claude Enterprise organizations only.